Whether the Anthropic human review setting of a workspace was switched on or switched off can be read from a before-and-after pair in the Claude Compliance API feed (`GET /v1/compliance/activities`). A `previous_value` of `true` with a `current_value` of `false` means the setting was disabled, and the reverse means it was enabled. Both booleans are optional and can be null. They appear, with `workspace_id`, on the `platform_workspace_anthropic_human_review_updated` activity.